A developer building a market-research tool runs each report as a multiagent session in Claude Managed Agents (beta). She wants a cost breakdown per thread, so she adds up the thread costs, and the sum doesn't match the session total.

That mismatch is expected. Each session thread has its own `usage`, which carries `list_cost` (consumption priced at public list rates) and `active_seconds`. Thread figures are rounded independently, and they leave out the session's running-time cost, so their sum won't equal the session's `list_cost` exactly. The session's `list_cost` is the authoritative number for the report, while thread figures show where spending went.

Names differ by SDK language. Java and PHP use `listCost` and `activeSeconds`. C# and Go use `Usage`, `ListCost` and `ActiveSeconds`.